Short Claude requests succeed through a LiteLLM gateway while requests with long thinking time out: this pattern points to the route in use. The Claude API emits empty events during thinking to keep the stream open, and some LiteLLM routes don't pass them along, whether or not the app displays summaries. A higher client timeout avoids the failure, as does switching to LiteLLM's `/v1/messages` route. The routes that drop the events are the OpenAI-format ones, including `/chat/completions`.